**Q: I've spent two days polishing my first prompt for Claude and it reads really well now. Should I get it perfect before I start evaluating?**

It doesn't have to be perfect, and reading well doesn't tell you that it works. In a prompt evaluation workflow for Claude, step 1 is to draft an initial prompt that you intend to improve. That draft becomes the baseline, the version that later revisions are tested against. You won't know whether it is effective until you evaluate it objectively, which means running sample inputs through Claude and scoring the responses with a grader. A starting draft can be very basic:

```python
prompt = f"""
Please answer the user's question:

{question}
"""
```

Score that version first, then make changes and compare the results.